Step 1 of the `portfolio-rebalance-review` skill in Anthropic's Claude for Financial Advisors plugin, titled "Pull Performance & Holdings", queries the household's connected portfolio platform for five groups of data. The first is accounts with registrations (taxable, IRA, Roth, 401k, trust) and market values. The second is holdings with quantity, market value, cost basis and unrealized gain/loss. Third comes QTD/YTD/1yr/3yr performance versus the assigned benchmark, net of fees. The fourth is the assigned model/target allocation and cash balances, and the fifth is recent flows: contributions, distributions and RMD (required minimum distribution) status.